**Q: How would I check in Python that my converted Allotrope file conforms to the official schema?**

The ASM schema overview in the instrument-data-to-allotrope skill, part of Anthropic's bio-research plugin, sketches a starting point for validating Allotrope Simple Model (ASM) output. It imports `json` and `jsonschema`, loads the output file, and reads the schema URL from the manifest, the part of the document that links to schemas:

```python
import json
import jsonschema
from urllib.request import urlopen

with open("output.json") as f:
    asm = json.load(f)

schema_url = asm.get("$asm.manifest", {}).get("$ref")
```

The overview warns that this example is simplified and that real validation is more complex. Full validation requires resolving `$ref` references, which the sketch does not do.